A yoga studio owner who rents rooms to other teachers wants to know how much her payment reminders should change from one renter to the next. She worries that softer emails will ramble and sterner ones will turn into lectures.

With the invoice-chase skill in Anthropic's Small Business plugin, the tone-specific addition to the body is at most one sentence. All reminders share the same facts, including invoice number, amount due and days overdue. A Gentle email, meant for customers scored `good-payer`, adds a single acknowledgment such as "I know things get busy". A Neutral email, for `occasionally-late` customers, adds nothing and gives facts only. A Firm email, for `repeat-late` customers, adds one sentence setting a deadline, such as "Please remit by [date]".